Competitive & Market and Scenario Analysis are two small groups in the required chart list of the initiating-coverage skill, from the equity-research plugin in Anthropic's financial-services repository. Competitive & Market holds two charts, chart_17 Market Share Breakdown and chart_18 Competitive Benchmarking. Scenario Analysis holds one, chart_13 Operating Metrics Dashboard. All three count toward the 25 charts that Task 4 requires.